**`BetaManagedAgentsSessionThread`**

`BetaManagedAgentsSessionThread` is the object returned by the Claude API's beta Archive Session Thread endpoint (`POST /v1/sessions/{session_id}/threads/{thread_id}/archive`). It describes one execution thread within a Managed Agents session and has `type: "session_thread"`. Apart from `type`, its fields are:

- `id`
- `agent`
- `archived_at`
- `created_at`
- `updated_at`
- `parent_thread_id`
- `session_id`
- `stats`
- `status`
- `usage`
- `workflow_run_id`